**Q: What problem was Bristol Myers Squibb trying to solve when it brought in Claude?**

Disconnected data. Bristol Myers Squibb (BMS), one of the world's largest pharmaceutical companies, has built up one of the industry's deepest scientific archives over decades, covering research, clinical, manufacturing and commercial data. According to Anthropic's customer case study "Speeding up new medicine discovery," BMS wanted to connect its people, systems and institutional knowledge so that data and expertise long trapped in separate systems could be put to use. The ambition covered the company's entire value chain, from early drug discovery through manufacturing quality and commercial operations.